When you line up Activity Feed attestation activities saved in your SIEM (security information and event management store) against today's results from the Compliance API's Security posture endpoint, either source can show something the other does not have. The daily Security posture check covers such a gap with a substitute record, kept apart from the real stored activities. That substitute is called a placeholder.